**Q: A colleague told me Claude Opus 4.7 accepts larger screenshots than Opus 4.6 before the API shrinks them. True?**

Your colleague is correct. According to Anthropic's May 13, 2026 computer and browser use guide, Claude Opus 4.7 supports higher-resolution images than the Claude 4.6 family (Opus 4.6, Sonnet 4.6, Haiku 4.5). For Opus 4.7, the API allows a maximum long edge of 2576 pixels and a maximum of 3.75 megapixels in total. The 4.6 family's limits are 1568 pixels and 1.15 megapixels. The higher ceiling is still a ceiling: an image sent to Opus 4.7 that exceeds either the long-edge limit or the total-pixel limit is internally downscaled.